Someone writing a skill may need to lay out a task that runs in a fixed order, or one that splits depending on the situation. Two workflow patterns cover these cases: sequential workflows and conditional workflows. Both are described in `references/workflows.md`, a file of the skill-creator skill. That skill sits inside the financial-analysis plugin of anthropics/financial-services, Anthropic's GitHub repository of reference agents, skills and data connectors for financial-services workflows.